**Azure admin consent in the Claude Office add-in**

The claude-for-msft-365-install plugin, kept in the GitHub repository anthropics/financial-services, is admin tooling for configuring the Claude Office add-in to call an organization's own cloud (Vertex AI, Bedrock, or an LLM gateway) instead of Anthropic's API. One of its commands, `/claude-for-msft-365-install:consent`, provides Azure admin consent URLs. Admin consent is a one-time approval for a whole tenant, and the command covers two kinds: approval for Entra SSO, and approval for Outlook's access to Microsoft Graph.

The first kind depends on a setting in the manifest, the XML file that configures the add-in. Consent for Entra SSO is needed only when the manifest sets `entra_sso=1`. Gateway and Vertex setups with org-wide config don't use Entra, so they can skip it. An organization that sets `graph_client_id`, which identifies its own Entra app, manages consent directly on that app instead.

Where Entra SSO consent does apply, it happens once per tenant. A Global Admin opens the consent URL and clicks Accept. Until that is done, NAA sign-in inside the add-in fails, and it fails for every user in the tenant.

The second kind is tied to Outlook. Microsoft Graph consent for Claude for Outlook is needed only when the Outlook manifest is deployed. It is separate from the `entra_sso` consent and is required even if `entra_sso` is off. When it is missing, every user hits a "Need admin approval" wall the first time Claude tries to read mail.